Typing from memory, a contractor entered his company's Microsoft sign-in address as `https://login.microsoftonline.com/<TENANT_ID>` when connecting a museum audio-guide script generator to Claude. The tenant is right, but every exchange is rejected.

Workload Identity Federation lets the Azure workload trade its Microsoft Entra token for an Anthropic access token, and the federation issuer record tells Anthropic who issues those tokens. Its `issuer_url` has to be an exact match for the `iss` claim inside the token. A v2.0 Entra token carries `https://login.microsoftonline.com/<TENANT_ID>/v2.0`, so the missing `/v2.0` ending breaks the match. This issuer record, with the lifetime value used for Entra Workload Identity on AKS, fixes it:

```json
{
  "name": "azure-prod-tenant",
  "issuer_url": "https://login.microsoftonline.com/<TENANT_ID>/v2.0",
  "jwks": { "type": "discovery" },
  "max_jwt_lifetime_seconds": 7500
}
```

Decode a real token first. If its `ver` claim reads `1.0`, the issuer is `https://sts.windows.net/<TENANT_ID>/` instead.